Before a meeting with the board, an in-house counsel named Tomas needs to recall what his company has already filed around battery cooling and what the latest strategy document said about it. He would rather ask in conversation than open each record by hand.

With the Lightbringer plugin connected to Claude, he can search and read his IP (intellectual property) portfolio from the chat. Lightbringer is a patent and invention management plugin in the Claude marketplace, and its listing names four kinds of material that users can search and read: inventions, patent applications, strategies, and reports. Tomas connects his Lightbringer organisation first, since access is scoped to it, then asks Claude to search for battery cooling and open the results. The plugin's tools include `search` and `fetch`.